**Q: I've been showing up to an MCP group's calls. How do I get my name on the list, and does that make me a WG Member?**

Ask one of the group's Leads to list you as a Participant. That request is the route in a Model Context Protocol (MCP) group, and in an interest group the Lead role goes by the name Facilitator. Being listed as a Participant does not make you a WG Member, short for working group member. These are two different participation levels. WG Member status has its own nomination process, in which an existing WG Member or Lead nominates you after sustained participation over 3 months.